**Managed settings and account variables in Claude Code 2.1.51**

Claude Code 2.1.51 allowed managed settings to be set via macOS plist or Windows Registry. It also added three environment variables that let SDK callers provide account info synchronously:

```
CLAUDE_CODE_ACCOUNT_UUID
CLAUDE_CODE_USER_EMAIL
CLAUDE_CODE_ORGANIZATION_UUID
```

These variables eliminated a race condition in which early telemetry events lacked account metadata.